**Why is Anthropic's Workload Identity Federation error so unhelpful? Expired token, wrong audience, same text every time.**

That sameness is deliberate. When `POST /v1/oauth/token` denies an assertion (the JWT your identity provider issued), it always answers with `401 authentication_error` and the fixed message `Authentication failed`, no matter which check rejected it. An expired `exp`, a mismatched `aud` and an unknown signing key all look identical to the caller.

The reason is security: if each check produced its own error, a caller could send crafted tokens and work out how your federation rule is configured. The real deny reason is recorded in the authentication history in the Claude Console, at `https://platform.claude.com/keys/workload-identity?tab=history`, rather than in the response.